**We created user profiles for all our customers. Do they all get ZDR now?**

*Every customer of our Claude app has a user profile, so I was going to announce zero data retention for everyone. Any catch?*

Hold the announcement. A user profile doesn't make an end customer (one of your own customers) eligible for zero data retention (ZDR). On the Claude models that your ZDR terms with Anthropic cover, you may offer it only to eligible business customers, and some of your end customers may not qualify. Eligibility is something you check as a separate step.

Watch for resellers as well. When an end customer serves Claude onward to customers of its own, ZDR can apply only to that end customer's internal use. The traffic it serves to its customers can't get ZDR.